**Constructor arguments and `_copy_client_with_bearer_auth`**

`_copy_client_with_bearer_auth` supplies a scoped sub-client in the Anthropic Python SDK. A helper that authenticates with a bearer token uses that sub-client, and it does not pass the token through per-call `extra_headers`. The same auth rules in the SDK's CLAUDE.md contributor guide cover precedence: an explicit constructor argument beats an environment variable, and the variable is read only when the argument is `None`.